**Labeling typed text as bug, feature, or question in a Claude Code mod**

Typing `/triage the export button does nothing` in Claude Code can print a label such as `Label: bug`, once a mod has registered `triage` as a command. A one-word reply needs few tokens, so the mod sets `maxTokens: 20`, and `timeoutMs: 15000` ends the wait after 15 seconds. If the model doesn't answer, the output is `Label: unknown`. The work happens in a JavaScript `command.run` hook that calls `$.model.complete` from the mods API.

```javascript
on('command.run', { command: 'triage' }, async ($, e) => {
  const r = await $.model.complete({
    model: 'haiku',
    system: 'Reply with one word: bug, feature, or question.',
    prompt: e.args,
    maxTokens: 20,
    timeoutMs: 15000,
  })
  const label = r.isAnswered ? r.text.trim() : 'unknown'
  return { text: 'Label: ' + label }
})
```